`SubagentStart`, `SubagentStop` and `TeammateIdle` are Claude Code hook events that follow other agents working in a session. `SubagentStart` fires when a subagent is spawned, and `SubagentStop` fires when a subagent finishes. `TeammateIdle` fires when a teammate in an agent team is about to go idle. Hooks on these events are user-defined handlers that Claude Code runs automatically.